**I just opened Claude Cowork for the very first time and I'm staring at it. What should I set up before handing it any work?**

Anthropic's Claude Cowork product guide lists three things for the first time you open it. Start by connecting your apps, which means authenticating the MCP connectors, such as Slack or Gmail, that you use most. Next, review the permissions model, which you can adjust for each chat or in your settings. The third item, granting folder access, is marked optional. Claude Cowork sees no files until you connect a folder, and it prompts you the first time you ask it to work with files.